"Client-side checks" and "server-side checks" are the terms used in announcements about the end of Claude Code's built-in Auto mode safety check. The first, "client-side checks", refers to the built-in safety check itself, which ends on February 16, 2027. The second, "server-side checks", refers to the review that the model provider performs, which is the default for Claude Desktop on an LLM gateway.